A migration ticket at a crossword-puzzle app reads: "Confirm last month's Claude conversations were moved into our bucket." The developer finished the storage setup yesterday, finds nothing older there, and suspects a failed sync.

No sync failed. Enterprise Frontier Safeguards (EFS), the Claude Platform beta that writes Sealed Safety Data to customer-owned storage, applies from the time the configuration takes effect. It doesn't apply to traffic from before that point. Data written earlier remains where it was written until it expires, so last month's clue-generation requests aren't relocated or brought under EFS. The ticket can be rewritten around the cutover: note when the setup took effect, treat Messages API requests in that workspace from then on as covered, and treat earlier data as staying in its original location until expiry.